The `encoder.py:260` row in the inventory for the toml 0.10.2 run of anthropics/code-migration-kit-with-claude-code received a correction in the skeptic round 1 audit. According to the audit, the variable `t` must be declared in the TypeScript translation with this type:

```ts
Array<string|number|(string|number)[]>
```

Without that declaration, the dead branch narrows to `never` under strict `tsc`, the TypeScript compiler.